**`disableRemoteControl` in Claude Code**

`disableRemoteControl` is the managed settings key that administrators use to restrict Remote Control in Claude Code. Remote Control is one of the paths that can carry session content off a machine, alongside shell commands, MCP servers, hooks and plugins. It differs from those paths in its telemetry: Claude Code's OpenTelemetry export has no dedicated event for Remote Control.